`/background`, alias `/bg`, is the Claude Code command that moves the current conversation into a background session, which you manage in agent view (research preview). It accepts an optional prompt as one more instruction first:

```text
/bg run the test suite and fix any failures
```

If Claude is responding when you run it, the response continues in the background session. While a `/ship` or `/steward` watch is on, `/bg` leaves the session in the foreground and prints the reason.